Whatever a shell session or a set of files looks like after one turn of a Claude API conversation, the application has to preserve it for the following turn, because the API holds no state. Running the command or editing the file also happens on the application's side: it reads the request from Claude's `tool_use` block, performs it locally and reports back with a `tool_result`. This arrangement is called client execution, and it applies to both the Anthropic-defined bash tool and the Anthropic-defined text editor tool.